**Refusing a connector from the command line**

A Claude Enterprise administrator holding an Admin API key with the `write:connector_requests` scope can turn down all members waiting on a directory connector from a shell, given the connector's `mcpd_` listing ID:

```bash
curl https://api.anthropic.com/v1/organizations/connector_requests/$DIRECTORY_CONNECTOR_ID/deny \
    -X POST \
    -H 'anthropic-version: 2026-10-21' \
    -H 'anthropic-beta: ce-connectors-2026-09-16' \
    -H "Authorization: Bearer $ANTHROPIC_API_KEY"
```

No body is sent here, so `block` keeps its default of `false` and no Connector Request Block is set. This command calls Deny Connector Request in the Claude API's beta Connectors API, which is unavailable to Claude Platform (Claude Console) organizations and to organizations with HIPAA readiness enabled.